**Q: I finished the ip-legal onboarding a while back and only just set up Box. Do I need to sit through the whole interview again for the plugin to notice?**

No, a flag handles that. In the ip-legal plugin from Anthropic's claude-for-legal repository, a user who sets up an integration after onboarding re-runs the cold-start-interview skill like this:

```
/ip-legal:cold-start-interview --check-integrations
```

The `--check-integrations` flag re-probes integrations only and updates `## Available integrations`. The full re-interview is a different flag, `--redo`. For any connector you still lack, the skill says the features that need it fall back to manual alternatives instead of failing silently.